**`MAX_WAIT_SECONDS` and the hold limit in a Python async tool loop**

`MAX_WAIT_SECONDS` is a constant, set to 600, in Anthropic's example loop for Claude async tools on the Messages API. It is passed as the wait tool's `max_wait_seconds`, and it is the starting limit for holding a wait call (leaving it unanswered). Any smaller integer `timeout_seconds` in a wait call's input lowers the limit, and the smallest value wins. Unless every call in the response is `wait`, the limit stays 0.

```python
limit = 0
if all(call.name == "wait" for call in calls):
    limit = MAX_WAIT_SECONDS
    for call in calls:
        timeout = call.input.get("timeout_seconds")
        if isinstance(timeout, int):
            limit = min(limit, timeout)
```